"Download a Claude-generated file" is an endpoint of the Compliance API, part of the Claude API. It returns the binary content of a file that the assistant created via tool use in a Claude chat. The call is a GET request to `/v1/compliance/apps/chats/generated-files/{claude_gen_file_id}/content`, where the path parameter `claude_gen_file_id` identifies which generated file to fetch.